**When a preserved-thinking fix leaves no trace**

A code change intended to stop a history edit goes in, and the comparison of first-break requests looks the same as before. For a Claude API harness on Claude Fable 5.1 or another model that invalidates `thinking` blocks after such edits, first ask whether any test conversation ran the changed code. If none did, the outcome is called a miss, and the remedy is to extend the test slice to cover that path. The other possibility is a wrong diagnosis. The comparison in question is the pair diff from `prefix_diff.py`.